**Read-only or read-write: comparing the access levels of ShipHero MCP**

A user who authorizes ShipHero MCP, the Claude marketplace plugin for ShipHero, signs in with their ShipHero credentials and makes one choice during authorization: read-only access or read-write access. The plugin's listing names a set of lookups and then a further set of actions that come with optional write access. Comparing the two sets by area shows what the choice affects.

**Inventory.** The lookup finds inventory by SKU (stock keeping unit). Write access adds adjusting inventory, moving stock and building kits.

**Orders.** A user can have Claude review unfulfilled orders. Creating and updating orders takes write access.

**Holds and tags.** Claude can investigate holds, while managing holds and tags is a write action.

**Shipments.** Tracking a shipment is a lookup, and recording one needs write access.

**Purchase orders.** These can be checked, and with write access they can be created.

**Returns.** Checking returns is among the lookups, whereas processing them is among the write actions.

**3PL charges.** Adding 3PL (third-party logistics) charges appears only in the list of write actions.

The decision turns on the intended work. Someone who plans only to look up inventory, review unfulfilled orders, investigate holds, track shipments, and check purchase orders and returns has no listed task that calls for write access. Someone who wants to change records in ShipHero from Claude, for instance to move stock or process a return, chooses read-write during authorization.